# Early termination compared with planned closure

Section 10.2 of a protocol drafted by the clinical-trial-protocol skill, from Anthropic's anthropics/life-sciences repository, describes two ways for a study to end.

| | Early termination | Planned closure |
|---|---|---|
| Starting point | One of six listed circumstances arises | The last participant completes the last visit |
| Data | All data up to termination are collected and the database is locked | All data are collected and entered, all queries are resolved, and the database is locked |
| Report | The final report goes to FDA and the institutional review board (IRB) | Statistical analysis is performed and the final study report is prepared |
| Further steps | Results are posted on ClinicalTrials.gov per 42 CFR Part 11 if applicable | All sites have close-out visits and study records are archived |

The six circumstances for stopping early are an unacceptable safety profile, in which the rate or severity of serious adverse events exceeds acceptable risk; futility shown by an interim analysis; external data that make the study obsolete or unethical; a request from FDA or another regulatory body; a sponsor decision on business, financial or strategic grounds; and failure to enroll enough participants within a reasonable timeframe.

An early stop also brings a round of notifications. FDA is told within the regulatory timeframe for IND/IDE (investigational drug or device) studies. The IRB hears immediately and is given the reason. Every enrolled participant receives a letter, all sites are informed, and the ClinicalTrials.gov status becomes "Terminated" with the reason stated.

Enrolled participants continue safety follow-up on the protocol's schedule or an abbreviated one. Adverse events are followed until they resolve or stabilize, and participants are encouraged to attend a final safety visit.